# How to set up adversarial evals for a commerce agent

These steps apply the two adversarial-eval rules of commerce-trust-safety, a skill in the commerce-builder Claude Code plugin from the anthropics/commerce-agents repository. An adversarial eval tests an agent against hostile input, such as third-party text that has been poisoned.

1. **Write the poisoned content as eval fixtures.** Poisoned listings, reviews and messages belong in fixtures of their own. None of them goes into the demo data or the catalog data.

2. **Merge the fixtures in for the run.** The poisoned records are merged in when an eval runs, and they stay outside the demo and catalog data.

3. **Know what a gate's refusal looks like.** In the reference agents, a gate is a check in code on a tool call, and a call that a gate holds does not come back as an error. It comes back as a normal tool result naming the gate, through `ToolOutcome.held` in `commerce_common/streaming.py`. On the host side, the `tool_result` event for that call carries this field:

```
status: blocked
```

4. **Pair every refusal case.** Each case in which the agent ought to refuse needs a should-serve counterpart, meaning a case in the same niche that the agent ought to fulfil. A suite made only of refusal cases could be passed by an agent that refuses too much; with the counterparts in place, the suite catches over-refusal as well.

5. **Consult commerce-evals.** The trust-and-safety skill points to the commerce-evals skill for the pairing rule.